**Detecting that a managed agent is done**

*I went looking for something like a "completed" event in the Claude Managed Agents stream and came up empty. What signals the end of the work? Python SDK.*

The signal is an event whose type is `session.status_idle`. Claude Managed Agents, which is in beta, emits it when the agent has nothing more to do. A tidy way to handle it is to dispatch on the event's type with `match` and leave the loop with `break` in that branch:

```python
for event in stream:
    match event.type:
        case "agent.tool_use":
            print(f"[Using tool: {event.name}]")
        case "session.status_idle":
            print("Agent finished.")
            break
```

The `stream` variable is the object you get from `with client.beta.sessions.events.stream(session.id) as stream:`.